When you want a code reviewer of your own design, Claude Code gives you two forms to write it in: a subagent or a skill. Writing one is what qualifies you to use this option. The review begins during a session, called by you or by Claude, and its location is the place where Claude Code is running.